`anthropic-java-mcp` is the add-on artifact, in the `com.anthropic` group, that holds the client-side MCP helpers for the Anthropic Java SDK. It is installed together with the core `anthropic-java` library, at an identical version. A Gradle build that uses the helpers with version 3.27.0 of the SDK therefore lists two dependencies:

```kotlin
implementation("com.anthropic:anthropic-java:3.27.0")
implementation("com.anthropic:anthropic-java-mcp:3.27.0")
```